**The connection hung mid-update and I can't tell if our Claude IP allowlist changed. How do I find out?**

Wait a few seconds, then read the list. After a timeout, a 503 or an automatic retry on the IP allowlist Admin API (beta), an earlier attempt might have been saved. With the Python SDK, which sends the beta header for you:

```python
import anthropic

client = anthropic.Anthropic()

allowlist = client.beta.organization.ip_allowlist.retrieve()
print(allowlist.ip_ranges)
print(allowlist.ip_ranges_version)
```

If your ranges are there, you're done. Otherwise apply your change to this list and send it with this version. Repeating a write that was already saved changes nothing, provided nothing else changed the list in the meantime. A request that the API refused saves nothing.